**What evidence an allow or deny verdict can draw on**

Earlier turns, the text of messages, extracted attachment text, tool calls, and tool results are the conversation material an AI security server can weigh, all of it up to the current model call. A check on how tools are defined, on the system prompt, or on Claude's hidden reasoning is impossible because none of those is ever sent. This body of content is the Inference hooks transcript, delivered in the prompt frame's `messages` array to Claude Enterprise organizations, the only ones with the feature.